**Our team practically lives in Slack and our issue tracker, and a couple of us check things from our phones. Would Grok Build fit into that, or is it a desktop-only thing?**

Going by its Claude Marketplace listing, the AI coding platform Grok Build covers all of those places. The listing names four: desktop, mobile, Slack, and the issue tracker that a team already uses. It frames this as working where a team already works and integrating with the tools it already has. Beyond those four, the listing makes a broader claim about integrations: "If it's in your toolchain, Grok Build can use it." That sentence is the listing's own assertion that any tool in a team's toolchain is usable by Grok Build.